The Compliance API for Claude Enterprise organizations has no endpoint that lists, retrieves, or deletes scheduled tasks. Its remote session list, which enumerates cloud sessions, does return cloud runs of Cowork scheduled tasks. The tasks behind those runs, however, cannot be enumerated, fetched, or removed through any of the API's endpoints.